**Inherited a service that calls `claude-fable-5`. Is the id still valid, and is there a billing reason to touch it?**

The id is valid. Claude Fable 5 (`claude-fable-5`) and its counterpart Claude Mythos 5 (`claude-mythos-5`) are an earlier release that is still served and selectable by id.

They match Claude Fable 5.1 in tier, limits and per-token pricing ($10 input, $50 output per million tokens), with one difference: cache reads cost $1 per million tokens against $0.25 on Claude Fable 5.1. A service that leans on prompt caching pays four times as much for those reads.

Test before you upgrade, since Claude Fable 5.1 adds three breaking API changes. For new work, prefer `claude-fable-5-2`.